**Invalid values in the `Anthropic-Allowed-Tenant-Ids` header**

The `Anthropic-Allowed-Tenant-Ids` header, which a network proxy injects to restrict reachable Claude for Government tenants, must hold valid tenant IDs when it is present. Claude for Government returns HTTP 400 with `tenant_restriction_header_invalid` if the header is empty, holds only whitespace or commas, or includes any value that is not a valid tenant ID. A valid ID is a lowercase UUID with dashes, optionally prefixed with `umb_`:

```text
Anthropic-Allowed-Tenant-Ids: umb_00000000-0000-4000-8000-000000000000
```